Supporting text in a review grid may be shortened only at sentence boundaries, with the cut marked, and it may contain neither paraphrase nor an ellipsis inside a sentence. That text is stored as `quote`, and `location` records where it sits in the document. Alongside them are `state`, one of `answered | not_present | unclear | needs_review`, and `value`, the typed answer, which is null unless the state is `answered`. Together these four fields form a cell in the tabular-review skill of Anthropic's corporate-legal plugin (claude-for-legal repository).